Claude Code Action, the general-purpose Claude Code action for GitHub pull requests and issues, is built on top of another Anthropic action. That foundation is the GitHub repository `anthropics/claude-code-base-action`, located at https://github.com/anthropics/claude-code-base-action. Claude Code Action itself is kept in a separate repository, anthropics/claude-code-action, whose documentation states this relationship.